**What do I gain from code execution tool version `code_execution_20260120`, and will my Claude Opus 4.5 deployment run it?**

Claude Opus 4.5 qualified. As of June 18, 2026, this version of the code execution tool was available on Claude Opus 4.5 and newer, Claude Sonnet 4.5 and newer, Claude Fable 5 and Claude Mythos 5.

It mattered for two reasons. `code_execution_20260120` was the version that added REPL state persistence. It was also the minimum version for programmatic tool calling, so an earlier tool version would not do if you planned to use that feature. Adopting it meant setting the tool's `type` to `code_execution_20260120`, with no beta header.